**The `infor_m3` tag**

`infor_m3` is the `source_system` value that the Claude for Manufacturing plugin puts on rows pulled from the Infor M3 ERP. The same tag begins every reference to an M3 record, in the form shown here with two record types, `mo` (manufacturing order) and `delivery`:

```
infor_m3:<record>/<id>
infor_m3:mo/<id>
infor_m3:delivery/<id>
```

The convention is set in the plugin's shared file `shared/erp-connectors.md`.